# Credential, quota, and size limits that break compaction

An LLM gateway can refuse the request that Claude Desktop on third-party (3P) sends to summarize and shorten a conversation. An expired gateway credential calls for a fresh sign-in by the user or a new key, and a used-up user quota calls for a higher quota; these cases log as `401`, `402`, or `403`. The gateway may also reject the summary request on a rule of its own, such as a token or request-size limit that you should lift or increase for these requests. That case logs as `400` with the gateway's error text.